Colin shipped a company plugin that runs an automatic check in Claude sessions at an insurance broker. On developers' machines the check has gone quiet during local coding work, and a different check that he never wrote now appears. Nothing in the plugin changed.

These checks are hooks, which run at set points in a session, and one place worth inspecting is the Enterprise Admin Console. In Claude Desktop on 3P (third-party), version 19.56994.0 or later, the console's Claude Code settings can add hooks to local Code sessions, and they can turn off the organization's plugins' hooks in those sessions.

Colin should review the console's Claude Code settings with whoever manages them and compare them with the hooks he intends to run. An administrator can also use those settings on purpose, to add a hook to local Code sessions.